Get Tunnel Certificate is an endpoint of the Claude Admin API for MCP tunnels. Given the ID of a tunnel and the ID of a certificate registered on it, the endpoint retrieves that single certificate. It is deprecated: `/v1/tunnels` on the Claude API supersedes it, and it will be removed after a migration window. Existing integrations keep working until then with the `mcp-tunnels-2026-05-19` beta header and the `org:manage_tunnels` scope.